**I keep second-guessing myself: when adding undocumented stuff to a Claude request in Java, which values do I wrap in `JsonValue` and which stay as ordinary strings?**

In the Anthropic Java SDK's documented pattern, only the body property is wrapped. Undocumented headers and query parameters are passed as plain strings, while an undocumented body property goes in as a `JsonValue`:

```java
import com.anthropic.core.JsonValue;
import com.anthropic.models.messages.MessageCreateParams;
import com.anthropic.models.messages.Model;

MessageCreateParams params = MessageCreateParams.builder()
    .maxTokens(1024L)
    .addUserMessage("Hello, Claude")
    .model(Model.CLAUDE_OPUS_5_6)
    .putAdditionalHeader("Secret-Header", "42")
    .putAdditionalQueryParam("secret_query_param", "42")
    .putAdditionalBodyProperty("secretProperty", JsonValue.from("42"))
    .build();
```

All three lines carry the value `"42"`, and just the last uses `JsonValue.from("42")`. Feed these methods trusted input data only, because a value passed to one can replace a value that the client sets, such as a header.